A recipe-planning app has a handler for long background jobs that only switches on once a job has started. One day Claude asks to pause when nothing is in progress, and the tool loop has no answer ready.

This is allowed with async tools on the Claude API. Once the wait tool (`"type": "wait_20261101"`, `"name": "wait"`), which lets Claude wait for a slow tool's result, is in `tools`, Claude can call `wait` in any response, even with no call running. The application has to answer every such call, so the handler must always be active.

The wait tool also counts as one of the request's tools. Where forced tool use is allowed, a `tool_choice` of `any` can pick `wait`, and a `tool_choice` of `tool` can name it. All of this requires a model that supports async tools.